**Override System Protections (macOS 27.3 and later)**

**Override System Protections** is the button to click when allowing Accessibility for computer use in Claude Desktop on macOS 27.3 or later. It lets the Claude app control your whole Mac. To reach it, open **System Settings > Privacy & Security > System & App Protection Override**. If Claude already appears in the list, remove it so that its access can be chosen when it is added. Click **+**, add Claude, and click **Override System Protections**. The other button, **Choose Apps**, leaves Claude unable to click or type reliably.